**Decision guide: patch or redesign an overloaded CI service?**

These questions draw on Anthropic's experience with its test impact analysis service, which selects the tests that run on each change in continuous integration (CI), as recounted by Sachin Malhotra in September 2026.

**How long will the next patch last?** Anthropic tried a bigger machine, then sharding, then daily restarts. They held for 70 days, 29 days and less than a day, in that order. Malhotra argued that such common techniques bought only a fraction of the time they had a year before.

**What would a redesign cost to build?** Anthropic's distributed replacement took a single engineer three weeks; Malhotra's estimate for the same project a year earlier was closer to a quarter. In his view, redesigns take a fraction of the time and are much more sustainable now that writing code is no longer the bottleneck.

**What will it cost to run?** The distributed architecture is more expensive to operate than the single process it replaced, Malhotra reported, but much easier to scale and memory profile.

**Who owns the service?** When strain appeared by October 2025 and the team was paged two days in a row, the response was to double the cores. Ownership was murky, Malhotra noted, because nobody wanted another piece of infrastructure and the CI team had bigger priorities.

**Where is load heading?** Malhotra's lesson is to "always plan for the exponential." He expects teams running agents to produce more pull requests and more tests, and anticipates that horizontally scaled test selection will become industry standard.